**Q: Can our compliance team see what people did in Claude Code on their own laptops, or only in hosted sessions?**

Yes, if your organization is on Enterprise. On August 11, 2026, Anthropic announced that the Compliance API returns transcripts of Cowork and Claude Code sessions that run on users' own machines. The Compliance API is the interface your compliance team uses to retrieve these session records. The capability was announced as a beta, and it is offered to Enterprise organizations. Anthropic also says there are some exceptions to which of these local sessions can be brought into an audit process.